A new hire on a research team runs a notebook that creates storage for a document wiki and is stopped by a permission error on `client.beta.memory_stores.create`. She is running the knowledge-wiki quickstart from anthropics/claude-quickstarts, where everything depends on Managed Agents (beta): memory stores, agents, sessions and dynamic workflows. Managed Agents is enabled by default for API organizations, and the SDK sends the beta headers itself, so she has no header to add. The step to take is to ask her organization's admin two things: whether Managed Agents was turned off, and whether her API key was restricted. The same advice applies if `client.beta.agents.create` is the call that returns the permission error.